A trailing `/v2` belongs in the path when Go code pulls in the SDK for the Claude API, both in the `go get` command and in the import statement. The full path of the Anthropic Go SDK is `github.com/anthropics/anthropic-sdk-go/v2`. Setup for a first request initializes a module, fetches that package, puts the code in `main.go` and runs the current directory.

```bash
go mod init claude-quickstart
go get github.com/anthropics/anthropic-sdk-go/v2
# write main.go, then:
go run .
```